**Q: Quick check: findings in the employment-legal investigation memo rest on preponderance of the evidence?**

Yes. The Conclusions section of the memo template in the internal-investigation skill, part of the employment-legal plugin in Anthropic's claude-for-legal repository, carries this line: "Findings are based on a preponderance of the evidence standard." The conclusions themselves are presented as a table with one row per issue. Each row gives one of three findings and a basis limited to one sentence:

```markdown
| Issue | Finding | Basis |
|---|---|---|
| [Issue 1] | Sustained / Not Sustained / Inconclusive | [One sentence] |
```